# The shared engine behind ACME Tickets

ACME Tickets, the entertainment demo in the anthropics/commerce-agents repository on GitHub, puts a storefront agent and a merchant portal agent on top of a single ticketing engine. That engine is the class `TicketingEngine` in `api/ticketing.py`, and both the storefront backend and the merchant backend use it.

Four rules define how the engine treats tickets. Availability comes from `remaining()`, which is capacity less the tickets that are sold, held or offered. A hold is temporary and expires after `HOLD_TTL_S`. A returned ticket becomes an offer to the waitlist. A transfer stays cancellable. The engine charges nothing.

Two files expose this example's routes. `api/main.py` contains the routes for holds, waitlist, wallet, transfer and demo-return, and engine notices reach the agent from there as app events. `api/merchant.py` serves the upcoming shows on the portal's overview and the `/pacing` read.

The shows come from fixture files, which carry dates that would otherwise slip into the past. The demo handles this at boot. Each show is dated as of the value `dates_anchored_to` in `catalog.json`, and the function `shift_event_dates` in `api/mock_ticketing.py` moves the shows forward by whole weeks so that they stay ahead of the clock. The pacing book and the order lines that name those shows move with them.